Two volunteers are organizing a community garden. One of them has used Claude to draft planting rules, map out a sign-up process and sketch a picture for the noticeboard. He wonders whether this mix of words, charts and artwork has to stay in the chat, and how his co-organizer could see it.

The Goodnotes listing in the Claude marketplace speaks to all three kinds of material. It says that users who have text, flowcharts or images can move their ideas from the chat to the page. What follows happens in the Goodnotes app, where the listing says the content can be refined, annotated and shared. So the volunteer can bring the rules, the sign-up flowchart and the picture into Goodnotes, adjust them, add his annotations and share them with his co-organizer.